# Code review: mirroring a Bedrock Managed Agents session from its events

This Python handler keeps a local copy of a Managed Agents session on Amazon Bedrock (beta). It receives each event as a dictionary.

```python
def apply(local, event):
    if event["type"] == "session.updated":
        local["agent"].update(event.get("agent", {}))
        local["title"] = event.get("title")
        local["budget"] = event.get("budget")
        local["metadata"] = event.get("metadata", {})
```

**`agent`.** Merging is wrong. The field is present only if the update changed `agent` (tools or mcp_servers), and then it holds the complete effective configuration, not a diff. Replace the stored value.

**`title` and `budget`.** Both are sent only when they changed, so `.get()` erases good values. A null `budget` means the update removed the budget, and an absent one means it was untouched.

**`metadata`.** With entries, it is the full metadata after the update. Absent or `{}` is ambiguous: the metadata is either unchanged or cleared. Only reading the session settles it.

**Missing cases.** `session.deleted` terminates the active stream and nothing follows it, so stop listening. `session.usage` is a periodic cumulative snapshot of usage and tracked list cost, so overwrite the stored one.

```python
def apply(local, event):
    kind = event["type"]
    if kind == "session.updated":
        for key in ("agent", "title", "budget"):
            if key in event:
                local[key] = event[key]
        if event.get("metadata"):
            local["metadata"] = event["metadata"]
        else:
            local["metadata_needs_read"] = True
        local["updated_at"] = event["processed_at"]  # when applied
        local["updated_by"] = event["sent_by"]       # None if not recorded
    elif kind == "session.usage":
        local["usage"] = event
    elif kind == "session.deleted":
        local["closed"] = True
```

One note for the interface: `session.updated` means at least one field changed, but the new configuration applies from the next turn. Do not show it as governing the turn in progress.